**I assumed `callTool` throws whenever a tool goes wrong, so a try/catch covers everything. Right?**

That covers only one of two failure paths in the TypeScript MCP client. When the tool itself fails, `callTool` doesn't throw: it returns a result with `isError` set. A `ProtocolError` is thrown in the other situation, when the server rejects the call or the result doesn't match the tool's output schema.

The client in the "Build an MCP client" tutorial handles both paths the same way in the end. Each one goes back to Claude through the Messages API as a failed `tool_result`, with `is_error` true, so that Claude can correct itself and try again. Errors of any other kind, such as a timeout or a closed connection, end the query instead.